**How long will the Anthropic Ruby gem wait on `messages.create` before giving up? Can I shorten it?**

Non-streaming requests in the Anthropic Ruby SDK time out after 10 minutes unless you change the limit. The `timeout` option takes a number of seconds. Set it on the client to cover every request, or put it in `request_options` to affect a single call:

```ruby
# All requests: 20 seconds
anthropic = Anthropic::Client.new(timeout: 20)

# One request: 5 seconds
anthropic.messages.create(
  max_tokens: 1024,
  messages: [{role: "user", content: "Hello, Claude"}],
  model: :"claude-opus-5-6",
  request_options: {timeout: 5}
)
```

The per-request value belongs inside the `request_options:` hash, next to the regular Claude API parameters.